**Updating a tunnel deployed from plain manifests**

A university library deploys its Claude Enterprise MCP tunnel with `kubectl apply`, letting staff search the catalog from Claude. A developer has been hand-editing the generated YAML whenever a setting changes.

For this kind of install, edits belong in `values.yaml`, and the manifest is rendered again from the chart. Working in the directory that holds `values.yaml`, he renders the chart to `rendered.yaml` with the chart version and digest that he verified:

```bash
helm template mcp-tunnel \
  oci://us-docker.pkg.dev/anthropic-public-registry/charts/tunnel:<chart-version>@<chart-digest> \
  -n mcp-tunnel \
  -f values.yaml > rendered.yaml
```

Next he deploys the output, either with Kustomize or directly:

```bash
kubectl apply -f rendered.yaml
```

He finishes by watching the rollout with `kubectl -n mcp-tunnel rollout status deployment/mcp-tunnel`. These commands use the default name `mcp-tunnel`, which an install with another install name replaces.